Eight ready-made tools are available to an agent in Claude Managed Agents without any handler code from the developer. Two of them reach the web, `web_search` and `web_fetch`, and the other six are `bash`, `read`, `write`, `edit`, `glob` and `grep`. All eight arrive together as one prebuilt toolset, whose type in the agent config is `agent_toolset_20260401`.